A verdict worded in any way other than exactly `PROVEN`, `PARTLY PROVEN` or `NOT PROVEN` gets ignored and is not shown for a module. The verdicts themselves are produced by a script, which keeps the computing apart from the showing. Showing them is the only part played by the live progress pane that the code-modernization plugin draws beside the Claude Code transcript.